Human-agent teams, meaning teams of people working with AI agents, tend to complete tasks at a higher rate. The Claude Academy course "Building Effective Human-Agent Teams" draws a consequence from this: the cost of misalignment and error is higher on these teams too. For that reason, the course treats setting the stage for success as critical.